**Q: What's `more-gohighlevel-tools` for? The other skills in Task Manager for GoHighLevel have obvious names, but this one doesn't.**

It covers the ground outside tasks. In the Task Manager for GoHighLevel plugin, the `more-gohighlevel-tools` skill reads or changes any part of GoHighLevel other than tasks, and it shows everything MakeBox can do there. MakeBox tools are what the plugin gives access to in GoHighLevel. The skill's description also sets out when it applies: it should be used when no other installed skill fits, and always before the first tool call.